Some customers of an e-commerce returns assistant already have records in the vendor's Claude organization, and the vendor's database stores those IDs. As shops begin paying for their own usage, the vendor worries about losing history or rewriting stored IDs.

Those records are user profiles: each lives in the developer's own organization and stands for one customer. Linked billing, in beta on the Claude API, connects a profile to a customer's Claude organization. An existing profile can be linked unless it is archived, and linking changes neither its ID nor its usage history. A shop without a usable profile gets a new one, created once, shown with the Python SDK:

```python
import anthropic

client = anthropic.Anthropic()

profile = client.user_profiles.create(
    name="Example Shop Inc.",
    external_user_details={"reference_id": "cust_2abc3def"},
)

print(profile.id)
```

An organization that Anthropic has limited to billing customers also sends `"access_type": "passthrough"`.